`verification_enabled` is an optional boolean on the `claude_code_review_config_updated` activity, returned by the Claude Compliance API at `GET /v1/compliance/activities`. It says whether the verification stage of Claude Code Review is now enabled for the organization. If the organization has not set a preference for verification, the field is absent from the activity and the default applies.